# Labels and Content Properties in Confluence Cloud

Confluence content can carry labels, which have a prefix and a name, and content properties, which hold arbitrary JSON. The API reference in the confluence-api skill of Anthropic's claude-tag-plugins repository documents both.

## Labels

Labels can be read in two directions. Starting from the label, `GET /api/v2/labels` returns all labels and accepts a `prefix` of `global`, `my` or `team`. The label's numeric ID then leads to the content that carries it, at `GET /api/v2/labels/{id}/pages`, `/blogposts` or `/attachments`. Starting from the content, a page, blog post, space or attachment exposes its own `/labels` endpoint, as in `GET /api/v2/pages/{id}/labels`.

Writing is split off from reading. According to the reference, v2 has no label write yet, so both changes go through v1. `POST /rest/api/content/{id}/label` adds labels from a body such as `[{"prefix":"global","name":"howto"}]`, and `DELETE /rest/api/content/{id}/label` removes the label identified by the `name` parameter.

## Content properties

A content property can be attached to a page, blog post, comment, attachment or space, and it is both read and written through v2. For pages, the endpoints are:

```
GET/POST        /api/v2/pages/{id}/properties
GET/PUT/DELETE  /api/v2/pages/{id}/properties/{propId}
```

The first path lists properties or creates one from the body `{"key","value":<any JSON>}`. The second addresses a single property, and a `PUT` there requires `version.number`.

Other resources repeat the page pattern under their own prefixes: `/blogposts/`, `/comments/`, `/attachments/`, `/spaces/`, `/custom-content/`, `/whiteboards/` and `/databases/`. The `/comments/` prefix serves footer comments (the thread at the bottom of a page) and inline comments (anchored to highlighted text) alike.